An agent working on Skyline, the University of Washington MacCoss Lab's protein analysis software, needs an orientation to the project and its documentation, along with the project's own rules for commits and pull requests. Principal developer Brendan MacLean encodes these as two separate Claude Code skills, loadable packages of expertise in an open format. Orientation comes from his skyline-development skill, while commit and PR conventions come from his version-control skill.